**Subject for federated access** is a value in the Claude Tag console that holds the full `sub` claim a Slack channel's new sessions put in their identity tokens, the signed JWTs Claude presents through Federated agent access. An organization Owner, or an admin with full Claude Tag management permission, finds it under **Claude's access > Channels**: open the channel's page, choose the **Advanced** tab, and copy it from **Identifiers**. Whatever follows `/agent/` in the value is the agent ID. The page and the agent ID exist only after Claude joins the channel or an admin sets the channel up.